Provisioning a new host for a webhook-triggered self-hosted worker in Claude Managed Agents (beta) includes two checks on the working directory, both made ahead of the handler's launch. The directory has to exist on that host, and the user that runs the handler needs write access to it. Anthropic's samples set this directory to `/workspace`. A macOS host needs `~/workspace` instead, written out as a full path, because its read-only root volume blocks `/workspace` and the SDK leaves `~` unexpanded.